# Comparison: Similar Technologies in Different Tiers

Biometrics, emotion recognition, deepfakes and policing tools each appear in more than one EU AI Act category in the `/ai-inventory` skill of the ai-governance-legal plugin (anthropics/claude-for-legal). The entries below come from the skill's summaries, which are not definitive text and need verification against the current Act.

| Topic | Article 5, prohibited | Annex III, high risk | Limited risk |
|---|---|---|---|
| Biometrics | Real-time remote ID in publicly accessible spaces for law enforcement (narrow exceptions); categorization inferring race, political opinions, union membership, religious or philosophical beliefs, sex life or sexual orientation; scraping facial images from the internet or CCTV for databases | Biometric identification and categorization | Categorization outside Article 5 scope |
| Emotion recognition | In the workplace or education (medical and safety exceptions) | Not named in the summary | Outside Article 5 scope |
| Deepfakes | Not named in the summary | Deepfake detection in law enforcement | Deepfakes |
| Policing | Predictive policing based solely on personality traits | Risk assessment, polygraphs, reliability of evidence, profiling | Not named in the summary |

Three prohibited practices fall outside these rows: subliminal or deceptive techniques that materially distort behavior, exploiting vulnerabilities of age, disability or socio-economic status to the same effect, and social scoring by public authorities leading to detrimental treatment.

Two further Annex III areas sit beside law enforcement. Migration, asylum and border control covers risk assessment, travel document verification and examination of applications. Administration of justice and democratic processes covers research and interpretation, and influencing elections.

The limited-risk tier also includes chatbots interacting with natural persons, and transparency obligations apply throughout it. A system that fits no earlier category is minimal risk.